Yesterday a bird-survey app's agent fetched data without trouble. Today its task includes a download from a new map-tile site, and that one request comes back with `403`. The team runs self-hosted Claude Managed Agents with the egress gateway turned on.

The gateway, `cma-egress`, is the sandboxes' only route to the internet, and it connects only to hosts in the server's `egress.allowed_hostnames` setting. It refuses any host that isn't listed with a `403` error. The fix is to add the exact public hostname, with no wildcard, and then apply the change.

On Docker Compose, the list is the comma-separated `CMA_EGRESS__ALLOWED_HOSTNAMES` line in `.env`, and this command applies it:

```bash
docker compose up -d
```

On Kubernetes, the team follows the procedure for applying a change to the settings file.